**What is the work_request.md file under memory_distill in the Claude cookbooks for?**

It is an example prompt template for memory distillation with Claude Managed Agents, Anthropic's hosted runtime for stateful, tool-using agents. The file sits at `managed_agents/example_data/memory_distill/prompts/work_request.md` in Anthropic's claude-cookbooks GitHub repository. It asks an agent to "dream over" a list of transcript files, which means reading through them and distilling what they show into a memory directory. The opening instruction reads:

```
Dream over the transcript files listed below: distill what they show into the memory directory at {mem_dir}.
```

Here `{mem_dir}` is a placeholder that stands for the location of the memory directory.